Developers working through Microsoft Foundry could already use Anthropic's Skills API and Files API at the time of their general availability announcement. Those on Google Cloud's Vertex AI were told that the updated computer use and browser use tools were coming soon. The one place where all four were listed as available at that point, the two APIs and the two tools, was the Claude Platform.